**Handoff note: finishing the EFS rollout for the scheduling app**

You're taking over our Enterprise Frontier Safeguards (EFS) work on Claude Platform. We answer No to the question about end users and we hold the key and bucket, so one user profile covers the whole application.

*The overall sequence.* Organization setup comes first, with the Claude Console used for its workspace step. Two steps follow: get a user profile approved for the whole application, and send its ID on every request. Verification with test requests closes the job.

*Finished.* The organization is set up, and the workspace has EFS on. The Console didn't ask about our end users and we had no approved profile, so I created an `application` user profile and requested EFS approval for it. That is also the route for anyone who turns on EFS with the Admin API.

*Waiting.* Approval hasn't arrived. Follow up through our Anthropic account team, which is where the request went.

*Yours to do.*
1. Put the profile's ID in the `anthropic-user-profile-id` header on every request, sent through the workspace with EFS on.
2. Once the approval is in, send test requests and check our bucket for new objects. Do this before real traffic starts.

*One caution for later.* We need just one user profile that is approved for the whole application. After ours has that approval, keep using it, even if a later setup run creates another profile.